During a product launch week, Jonas kept hitting moments when his chosen model was overloaded in the middle of a Claude Code session. Each time he stopped, switched to another model by hand and tried again.

Claude Code 2.1.166, released June 6, 2026, added the `fallbackModel` setting to automate that switch. A fallback model is a substitute used when the primary model is overloaded or unavailable. The setting accepts up to three of them, and Claude Code tries them in order, so Jonas lists his preferred substitute first and his last resort third.

The same release made the `--fallback-model` command-line flag also apply to interactive sessions, the kind Jonas types in all day. He can configure `fallbackModel` in his settings or pass `--fallback-model` when he launches `claude`.